**Two Layers of Retry Compared: async-retry and Bull**

The Recording Download Pipeline guide, part of the partner-built Zoom plugin in the anthropics/knowledge-work-plugins repository, moves Zoom cloud recordings into S3 and retries failures at two levels. The inner level repeats the upload call within a single job. The outer level applies to the whole job in a Bull queue, a Redis-backed job queue.

| | Inner layer | Outer layer |
|---|---|---|
| Package | `async-retry` | `bull` |
| What is retried | The `uploadToS3` call | The queued job for one recording file |
| Where it is configured | Inside `downloadWithRetry` | In the call to `recordingQueue.add` |
| Count setting | `retries: 3` | `attempts: 3` |
| Timing settings | `factor: 2`, `minTimeout: 1000`, `maxTimeout: 10000` | `backoff: { type: 'exponential', delay: 5000 }` |

The inner layer starts with `const retry = require('async-retry')`. The guide's `downloadWithRetry` function passes `retry` an async function that calls `uploadToS3`, along with these options:

```javascript
{
  retries: 3,
  factor: 2,
  minTimeout: 1000,
  maxTimeout: 10000,
  onRetry: (error, attempt) => {
    console.log(`Retry attempt ${attempt}: ${error.message}`);
  }
}
```

The `onRetry` callback logs which attempt is under way and what the error said.

The outer layer is set when a job enters the queue:

```javascript
await recordingQueue.add(
  { file, meetingUuid: uuid, topic },
  { attempts: 3, backoff: { type: 'exponential', delay: 5000 }}
);
```

Because the queue's processor calls `downloadWithRetry`, the two layers stack: each job attempt includes the async-retry loop, and Bull's retries come on top of it.